**"The edge case to watch" in the agent-sdk-workshop README template**

"The edge case to watch" is the final heading in the agent README template of anthropics/agent-sdk-workshop. Here the author describes a scenario in which the obvious move is wrong. The template prompts for three explanations: what a lazy agent does in that scenario, what a well-prompted agent does, and where in the data the signal is hidden.